Measurable outcomes in drug discovery, experimental design, literature analysis and research efficiency are the goals on which Anthropic says one of its on-demand webinars gives practical insights. The intended viewers are those still assessing AI for a research team, along with those expanding an existing deployment. That webinar is called "Claude for Life Sciences: Accelerating Discovery from Hypothesis to Breakthrough."